Before sitting down to set up the team's new tool for tracking regulators, a general counsel wants to know what will be asked and in what order, so she can have the right folder and answers ready.

The `cold-start-interview` skill in the `regulatory-legal` plugin (anthropics/claude-for-legal) gives Claude a four-step workflow:

1. Check the existing configuration file.
2. Interview the user. Part 0, on the user's role and integrations, comes first. After that come the questions on which regulators to watch, where policies live, and what is material.
3. Connect the policy folder and index the policies.
4. Write the watchlist and materiality threshold to `~/.claude/plugins/config/claude-for-legal/regulatory-legal/CLAUDE.md`.

She should therefore arrive knowing her role, the regulators she follows, the location of her policy documents, and what she treats as material.